Generating a long report in a background task needs no live output, yet it still has to be streamed if the token limit is large. The beta Anthropic Rust SDK answers a non-streamed Claude API request with a large `max_tokens`, such as `64_000`, with an error. The way around it takes two lines: open the stream with `client.messages().create_stream(params).accumulate().await?`, then get the completed message from `stream.final_message().await?`.